**Q: I'm new to building MCP Apps for Claude. While testing, I closed the side panel once, and now my app won't open there automatically anymore in that chat. Did I break my config?**

Your config is probably fine. The `preferredDisplayMode` field, set to `fullscreen`, asks Claude to open a view in the side panel without a click. If the user closed the panel earlier in the same conversation while it showed a view from your connector, a view with that field stays in the conversation.

Either of two actions clears the condition. You can open one of your connector's views with the expand button, the icon that Claude shows above an inline view, or you can reload the page. Other causes, such as a narrow window, can still keep the view inline afterward.